Noah, a new communications assistant at a wildlife charity, uses the charity's Claude account to rough out newsletter drafts. His early attempts are messy, so he has been deleting chats each evening in case teammates can scroll through them. He'd still like his editor to read one good exchange.

The nightly cleanup isn't needed to keep drafts from teammates. On Claude Team and Enterprise plans, each person's chats are private by default, and other staff see a conversation only if the person who had it shares it with them. Noah can keep his drafts and share just the one conversation with his editor. Owners and Admins can't browse conversations in the app either, although the Primary Owner can run an organization-wide data export that includes all conversations.